**Create Federation Rule and List Federation Rules**

Create Federation Rule and List Federation Rules are beta endpoints of the Claude API. One creates a federation rule with `POST` and the other lists federation rules with `GET`, at a shared path:

```
POST /v1/organizations/federation_rules
GET /v1/organizations/federation_rules
```

The credential for both is an OAuth access token with the `org:admin` scope, which comes from `ant auth login --scope org:admin` or a workload identity federation rule. Admin API keys are not accepted.